Nadia is finishing a Model Context Protocol (MCP) server for a newsroom's photo archive. During testing, a colleague sends a request for the next batch of results with a made-up continuation token. Her server currently answers with an empty list, which makes the archive look as if it has run out of photos. She wants to know the proper reply.

MCP pagination calls that token a cursor, and it arrives in `params.cursor` of a list request such as `resources/list`. According to specification version 2026-07-28, an invalid cursor SHOULD result in an error with code -32602 (Invalid params). Servers SHOULD also handle invalid cursors gracefully. Nadia changes her handler so that a cursor it cannot accept produces error -32602 in place of the empty list.